**Re-sent invites have their own activity type**

*I assumed that re-sending an invite just shows up as `org_user_invite_sent` in the Claude Compliance API feed. Right?*

There is a separate type for it. When an organization user invite is re-sent, `GET /v1/compliance/activities` reports it as `org_user_invite_re_sent`, so include that value in your `activity_types[]` filter if you want re-sends. The activity has three optional, nullable detail fields: `invited_email`, the address the invite was re-sent to; `invited_role`, the role the invited user will receive on joining; and `invited_seat_tier`, the seat tier they will receive on joining. Note the spelling of the type, with an underscore between `re` and `sent`.